**We run logistics, not fraud review. Is wiring a Claude Managed Agent to our MongoDB data a big integration, and does the fraud example even apply to us?**

The integration is small, and the example carries over. Grounding a Claude Managed Agent in MongoDB takes only a few lines of `pymongo`, the Python driver, behind a custom tool. A custom tool is one that your application executes: the agent emits an `agent.custom_tool_use` event, your handler queries MongoDB, and you reply with a `user.custom_tool_result` event. The Claude Cookbook's MongoDB Atlas fraud-review agent is one instance of that shape, and its patterns are not tied to any vertical. Swap the collection and the tools for your own, and the same structure grounds your agent.